**Questions and answers on Anthropic's webinar "How the Claude Code team does code review"**

*What difficulty does the session start from?*
It starts from volume. The description of the webinar, which Anthropic scheduled for November 18, 2026, says that once agents are writing the code, pull requests (proposed changes awaiting review and merge) accumulate more quickly than anyone can read them.

*What outcome does Anthropic report?*
By Anthropic's account in the webinar description, merged pull requests more than doubled while the revert rate fell by more than 40%. A revert is the undoing of a merged change.

*Who does the reading in that account?*
Mostly machines do. The description says most of the reading was moved to machines, while human attention was concentrated where the risk is.

*How was the session to handle human sign-off?*
Scaling human approval by risk was one of the announced lessons. The approach uses tiers, and the change itself sets the tier. The author of the change does not.

*What role do earlier failures play?*
They become evaluation material. Another announced lesson was how to turn past incidents and reverts into an eval, meaning a test of how well a system performs, that improves the reviewer over time.

*Are the figures results that attendees were promised for their own teams?*
No. The drop of more than 40% in reverts and the more-than-doubled count of merged pull requests describe Anthropic's own experience, as Anthropic reports it.